**Q: I work in corporate strategy and write a lot of competitor profiles. What would I get back if I asked Claude for one with IDC Quanta connected?**

Anthropic's October 28, 2026 article on IDC uses this case as an illustration of IDC Quanta, IDC's technology intelligence platform, in Claude. In the example, a corporate strategy lead asks Claude for a competitor brief. Claude returns four things about the competitor: its positioning, market share, product capabilities and recent acquisitions. The brief is cited to IDC's research. On timing, the article says that a job that used to take a day's worth of research is complete in minutes.